More often than a missing connector, the reason to fall back from a meeting-intelligence tool such as Zocks is that it holds no contact or meetings for the household. In either case the next stop is the CRM's record of earlier meetings, and pasted or uploaded notes are used only when both systems are unavailable. When the tool does have data, its AI results and summaries outrank the raw transcript, which is kept for verbatim client wording. That order of precedence is set by `/pre-meeting` in Anthropic's Claude for Financial Advisors plugin.